**Decision guide: edit or leave a search hit in an `anthropic` Python SDK 1.x upgrade**

Text searches for a 0.x to 1.x upgrade of the Claude API's Python SDK return many names that other code shares. Classify each hit before changing it.

| Hit | Affected when | Leave when |
|---|---|---|
| `temperature`, `top_p`, `top_k` | It feeds an Anthropic SDK call, as a keyword argument or a quoted dict key. | It is unrelated, such as a thermostat's `temperature`. |
| `output_format` | The value is a raw dict, `output_format={...}`. | It is the helper argument `output_format=Model`. |
| `import httpx`, `from httpx` | The module passes `httpx` objects to the SDK. | The calls go to other services. |
| `.parse(` | It is `messages.parse(stream=...)`. | The match is unrelated, like `urllib.parse` or pydantic's `.parse_obj`. |
| `isinstance(` | It checks `Stream` or `AsyncStream` and is aimed at message streams. | It tests other types. |
| `body=` | Raw `bytes` go to `client.get`, `post`, `put`, `patch` or `delete`. | The value is not bytes. |

The sampling row exists because 1.x removes those three parameters. The `httpx` row exists because the SDK's HTTP layer is now `httpx2`. The `output_format` row separates two forms with one name, and the form that passes a model class works as before. For `body=`, bytes can arrive as a `b"..."` literal, an `.encode()` result or a variable, so a variable may need tracing to its assignment.

One more signal is `compaction_control`, which marks client-side tool-runner compaction, another pattern that the upgrade touches.

Tests, README snippets and notebooks inside the agreed scope get edited. Installed packages and vendored third-party code are never touched.